**Cowork cloud sessions: environment writes by plugins**

A Cowork cloud session is a Claude Code session that asks its organization for its settings. There, with or without the `sec-default` mod seated, a plugin, built in or not, sets or unsets only a variable the settings `env` filters would let a person's own settings file set. Other writes, proxy and certificate variables included, are answered `{ deny }`. Plugins the container's managed settings enable are held alike, since the session may be able to write that file. So is any name a higher settings tier sets: project, local, a `--settings` file or the organization's `env`.